Your worker serves the custom tool, but the agent's call to it still has not come back, and the session shows `idle` with stop reason `requires_action`. On a self-hosted sandbox in the Claude Managed Agents beta, that state after a custom tool call has two causes, and the lack of a serving worker or client is only one of them. With that cause excluded, the remaining explanation is that the call is waiting for your tool confirmation.